**We preinstall Claude's programs on our SSH hosts. Anything to watch when a new Claude Desktop release ships?**

Watch the order of the rollout. With `sshHostProgramsPreinstalled` on, Claude Desktop on 3P (third-party deployments) takes its helper only from the root-owned folder `/usr/libexec/claude-desktop-ssh` on the host. Claude Code also comes from that folder unless a host's launcher locates it. The app uploads neither program, so it won't fill the gap itself when the folder lacks a release's programs.

Hold app updates until the SSH hosts have that release's programs in the folder, and only then let devices update. Devices that update first cannot connect. This applies to every release, not just the first deployment.